**Questions from a platform team shipping Claude Code managed settings files**

*We put a managed settings file in the runner image of our self-hosted environment. Will Claude Code cloud sessions use it?*

They read it, with a condition. Under the default behavior, the file applies only when server-managed settings deliver no policy key. The keys that Claude Code reads from every admin source are the exception to that condition. To have both sources apply, use the opt-in `"merge"` value of `managedSourcesBehavior` in place of the default, `"first-wins"`.

*Does that file matter for Claude Tag?*

Yes. Claude Tag sessions get no server-managed settings, but in a self-hosted environment they read the runner image's managed settings file.

*Can `managed-settings.json` or `managed-mcp.json` be a symbolic link?*

Either can, as can any file-based policy file. Claude Code reads whatever file the link leads to. On Linux the system directory is `/etc/claude-code/`. A link that leads out of the system directory, or one that Claude Code can't confirm stays inside it, still delivers the policy, but `/status` and `claude doctor` display a warning with the file's name. Retargeting the link to a file inside the system directory clears it.

*We added a `policyHelper` entry. When does it start working?*

A new or modified `policyHelper` entry, one of the delivery-control keys, takes effect the next time Claude Code launches. Server-managed settings can shadow the helper at that launch. If they do, the helper runs once a fetch reports that those settings have been removed.